**Q: Zoom Meeting SDK errors: which ones count as auth problems and which as web environment problems?**

The Meeting SDK triage intake in the partner-built Zoom plugin for Claude lists examples for both symptom buckets. Signature/auth covers "Invalid signature", "signature expired" and "invalid parameter". Web environment covers "Joining meeting timeout", "organization disabled access", "SharedArrayBuffer" and "gallery view". Two placements are worth remembering: "invalid parameter" is filed under signature/auth, and "organization disabled access" is filed under web environment. The intake has two further buckets, UI/customization and media, and it tells the person triaging to pick one bucket for the symptom.